Marcus, a warehouse operations lead, types requests to Claude from his phone between shifts. He has learned to write @Claude in team channels, and out of habit he goes back to add it whenever he forgets it in his one-on-one chat.

In a direct message (DM) with Claude Tag, that step is unnecessary, because the @-mention is optional there. Marcus already has Claude posting meeting prep notes in the DM each morning, and he can send follow-up requests in the same DM as plain text. He can write "Add a Monday list of deadlines at risk" or "List my routines" with or without the mention.

If Claude does not answer in the DM, he should ask his admin. DMs use a Claude account of his own in the organization, and an Owner can turn them off for everyone.